A key check in Claude, for an AWS KMS key used with customer-managed encryption keys (CMEK), leaves entries in AWS CloudTrail. Each check adds four access-denied errors to the log. These errors are expected, so their presence alone doesn't show that the key is set up incorrectly. They can be filtered out of CloudTrail.